A clinic's practice manager wants help with replies, but most of his unread messages are announcements and long threads that need no answer. He has no use for a drafted response to the parking notice. In a Claude Cowork message sweep, which rounds up unread Slack, Teams and Gmail messages by topic, the fix is to sort by the action needed:

```
For each topic, tell me whether it needs a reply from me, needs reading, or is just FYI. Draft a reply for everything in the first bucket and keep each to three sentences or fewer.
```

Separating "needs a reply" from "needs reading" from "FYI" means that drafts land only where he would actually type something. The other two groups remain a list he can skim.